**Verifying an MCP tunnel release from a restricted network**

On a machine with tight outbound rules, the cosign check of a Claude Enterprise MCP tunnel chart or image can stop before it passes. Leave that chart or image uninstalled and don't start it. If the message on screen is `tuf refresh failed`, you have two ways forward: move the check to another machine, or open the connection to `tuf-repo-cdn.sigstore.dev`.